A design agency's developer, Freya, shows clients the files that her agent retrieves from an asset library, which runs as an external MCP (Model Context Protocol) server. She currently pulls the files out of the tool's text output with a regular expression.

That text exists because Claude receives each MCP `resource_link` block as a line of text in the tool result. An app built on the Python Agent SDK should not parse it. To render the files the server returned, Freya reads the `resourceLinks` key of `UserMessage.tool_use_result`, which holds a list of dicts:

```python
if isinstance(message, UserMessage) and message.tool_use_result:
    for link in message.tool_use_result.get("resourceLinks", []):
        print(link)
```

The key needs Python Agent SDK 0.2.150 or later and Claude Code v2.1.257 or later. It is absent on results without links and on subagent results, and it holds at most 50 links per result.